# Subagent output scanning in Claude Code

A subagent in Claude Code does delegated work in a separate context and returns a final report. Along the way it may read files, web pages, or command output that the user never looked at, and text from those places can contain instructions aimed at the main conversation. For that reason Claude Code scans every subagent's final report before Claude reads it.

The scan is additive. It deletes nothing and rewords nothing, and it makes only two kinds of visible change.

**Backslash insertion.** Some text imitates Claude Code's own output, such as a `<system-reminder>` tag or a line that begins with `Human:` or `Assistant:`. The scan inserts a backslash into that text so that it reads as ordinary content and is not mistaken for part of the conversation.

**Marker line.** The scan adds a line at the top of the report that starts with:

```text
[harness: subagent output matched instruction-shaped pattern(s):
```

Two situations trigger it: the report imitates a tag like `<system-reminder>`, or the report mentions permission settings such as `bypassPermissions` or `--dangerously-skip-permissions`. A mention of a permission setting earns the marker line only, and the mention itself is left exactly as written.

**Limits of the scan.** The scan makes no judgment about whether content is malicious. It also leaves unchanged what an instruction inside a report is able to do: if a report leads Claude to make a tool call, that call still passes through the session's permission checks and sandboxing. Scanning does not replace restricting what a subagent can reach in the first place.